**Letting users name their conversations**

Auto-generated summaries are enough for a quick glance, but people often want a real name such as "Haiku corner" on a past session. Once such a name is set in a Python app on the Claude Agent SDK (v0.1.51 or later), it appears in the `custom_title` field on the next `list_sessions()` read and is also what `summary` displays. The name is stored as a title entry added to the transcript, and the function that adds it is `rename_session()`.

```python
from claude_agent_sdk import rename_session

rename_session(session_id, "Worktree CLI naming brainstorm", directory="/path/to/project")
```